The Meeting SDK iOS lifecycle guide in the partner-built Zoom plugin (anthropics/knowledge-work-plugins) names four failure domains, meaning areas where a Zoom Meeting SDK iOS app can break. The first is expired or mismatched signature data. A second is a role/host-token mismatch in the start flow. App lifecycle interruption is the third, and the last is incomplete delegate registration before meeting transitions.